**Continuing a terminal Claude Code session in Claude Desktop**

Moving a conversation from the terminal into the desktop app, without leaving its transcript behind, became possible on 2026-08-27. A user could look through the Claude Code sessions launched from a terminal on that computer, pick one, and carry on with it in the app on the same transcript. Claude Desktop v1.40609.0 provided this in Code through one command:

```
/resume
```